On August 2, 2026, Anthropic ran 210 knowledge-work tasks once each and had a Claude model grade the deliverables against rubrics. That choice of grader means the absolute numbers may not equal those published elsewhere for the same benchmark. The tasks came from the released gold set of GDPval, and the results appear in the Claude Platform guide "Optimizing for cost and intelligence."